A backend developer inherits a notebook in which the Claude model name is typed out in nine different places. Each time the team changes models, he searches for the string and sometimes misses one.

The Claude Cookbook recipe "Tool search with embeddings", a Python guide to finding tools on demand with semantic embeddings, avoids this by defining the model once. Its setup code declares a constant for easy updates:

```python
# Define model constant for easy updates
MODEL = "claude-sonnet-5-5"
```

The constant sits in the setup cell, after `load_dotenv()` and before the client is created with `claude_client = anthropic.Anthropic()`. The model the recipe uses is `claude-sonnet-5-5`. If he copies the pattern and refers to `MODEL` throughout his own notebook, a model change means editing that one line.